# Design note: placing a gateway between Claude Code and Claude Platform on AWS

**Context.** Claude Code normally sends traffic for Claude Platform on AWS (the Anthropic-operated Claude API with AWS authentication) to a URL computed from the AWS region. A corporate proxy or LLM gateway can sit in that path. `ANTHROPIC_AWS_BASE_URL` points Claude Code at it.

**Option A: the gateway passes requests through.** Claude Code attaches its usual workspace and authentication headers and sends them to the proxy's address. Any gateway works provided that it forwards those headers unchanged.

```bash
export CLAUDE_CODE_USE_ANTHROPIC_AWS=1
export ANTHROPIC_AWS_WORKSPACE_ID=wrkspc_01ABCDEFGHIJKLMN
export ANTHROPIC_AWS_BASE_URL=https://anthropic-proxy.example.com
```

**Option B: the gateway signs.** SigV4 is the request-signing method used with AWS credentials. Where the gateway does this signing itself, Claude Code should send unsigned requests, and the gateway adds the SigV4 headers before it forwards them to AWS.

```bash
export CLAUDE_CODE_USE_ANTHROPIC_AWS=1
export CLAUDE_CODE_SKIP_ANTHROPIC_AWS_AUTH=1
export ANTHROPIC_AWS_WORKSPACE_ID=wrkspc_01ABCDEFGHIJKLMN
export ANTHROPIC_AWS_BASE_URL=https://anthropic-proxy.example.com
```

A gateway that demands a token of its own receives it from `ANTHROPIC_AUTH_TOKEN`.

**Verification.** Start Claude Code with `claude` and look for `Claude Platform on AWS` in the startup banner, which signals that the provider is active. Next, run `/status`, the quickest check that Claude Code is targeting this provider at all. It reports the resolved provider along with whatever was explicitly configured among the workspace ID, region, base URL override and auth-skip setting. Both options set an override, so the output should include `Claude Platform on AWS base URL` together with `Workspace ID`, `AWS region` and an `API provider` line that reads `Claude Platform on AWS`.